An automation engineer writes a job that posts "someone changed Claude's settings" whenever a channel's last-modified time moves forward. It fires one morning, yet every setting looks the same as the day before.

His job reads too much into `updated_at`. In the `anthropic_beta_claude_tag_slack_channel` data source of the Anthropic Terraform provider (public beta), this read-only attribute is the time Claude Tag's record of the Slack channel last changed. It moves on every change to a setting, but it can also move when something changes that no response holds. A later value therefore says to read the channel again. It does not say that a setting changed.

His job can treat the newer time as a prompt to fetch `settings` and compare them with the previous values. It also cannot rely on this time to notice Bundles: attaching or detaching a Bundle does not by itself move `updated_at`.